Cash entries, payroll, accounts payable accruals, depreciation, prepaid amortization and intercompany posting are first-day work in a month-end close, done by staff accountants and payroll. The second business day brings revenue recognition, the accruals still outstanding, reconciliation of the AR, AP and FA subledgers (receivables, payables and fixed assets) and FX revaluation of foreign currency balances, with the revenue accountant, AP/AR and treasury responsible. These two days are labeled T+1 and T+2 in the typical 5-day close calendar found in the close-management skill of Anthropic's finance plugin.